**Q: I asked @Claude in our Slack channel to respond only when mentioned, but it never confirmed. Is there a settings screen for this?**

Yes, each channel has a Configure page for Claude Tag. When Claude doesn't confirm your request to respond only when @-mentioned, change the setting there:

1. Open the **Configure** link in the footer of any Claude reply in the channel.
2. Turn off the **Respond automatically** toggle.
3. Click **Save**.

**Respond automatically** is the default that lets Claude answer top-level channel messages without a mention. If the Configure page says an admin has locked the channel's settings, ask an admin to turn automatic replies off for the channel. That means an admin of your organization's Claude account at claude.ai, who is often not your Slack administrator.